`storage_attached_during_archive` is a Claude API Workspaces error with HTTP status 409. It means that the Workspace was archived, but External Storage was attached to it during the archive and is still attached. Detaching the storage takes a second archive of the Workspace, made by a caller who holds the `data-controls:external-storage:attach` permission. The error's `details` object is of type `StorageAttachedDuringArchiveErrorDetails`. Archiving uses the Archive Workspace endpoint:

```
POST /v1/organizations/workspaces/{workspace_id}/archive
```